**Checking what a group grants before adding someone to it**

*I have a Claude Enterprise group from the Admin API. How can I tell what joining it would give a new hire?*

Start with the group's `role_ids` field, which lists the IDs of the custom roles attached to it. Resolve each ID to a name and permissions with the custom role endpoints:

```
GET /v1/organizations/rbac_roles/{rbac_role_id}
GET /v1/organizations/rbac_roles/{rbac_role_id}/permissions
```

Be ready for some lookups to return 404. Groups are shared across your parent organization, while each organization under it keeps its own role catalog. A group can therefore list a role that belongs to a different organization under the same parent, and fetching that role returns 404 for your key.